**Design note: where our service sends `eager_input_streaming`**

*Context.* Our service streams Claude responses and exposes a tool whose input is a whole file body. By default the Claude API buffers and validates each tool-input parameter before emitting any `input_json_delta` event for it, so a 20K-token parameter leaves a multi-minute silence on the stream. Setting `eager_input_streaming: true` on the tool definition turns off that buffering for the tool. The service runs on several platforms, so we need a rule for each route.

*Supported platforms.* The field is available for all models on six platforms:

- the Claude API
- Claude Platform on AWS
- Claude Models on Google Cloud (Anthropic managed)
- Amazon Bedrock
- Vertex AI
- Microsoft Foundry

On these routes we set the field on the file tool.

*Exception 1: older Bedrock deployments.* Bedrock deployments of Opus 4.5, Opus 4.6, Sonnet 4.0, Sonnet 4.5 and Haiku 4.5 have answered the field with a 400. The rejection has been observed but is not a certainty, so we drop the field for such a deployment if it returns that error.

*Exception 2: custom `base_url`.* Some installations route traffic through their own gateway or proxy, and that intermediary may reject the field. Here the default is reversed: the field stays off until the operator confirms that the upstream is the real API.

*Consequence.* Where the field is on, the API no longer validates the parameter. The service therefore checks the parsed input against the tool's schema before running the tool, and runs tools only when `stop_reason` is `tool_use`.